# Multi-round tool results in the Model Context Protocol

The 2026-07-28 revision of the Model Context Protocol (MCP) divides connections into two protocol eras: legacy, meaning before that revision, and modern, meaning as of it. One modern-era feature is the multi-round tool result, abbreviated MRTR.

A tool on a modern connection does not have to answer a `tools/call` with its final result. It can return `input_required` and embed a request for the client: an elicitation, a sampling request, or a `roots/list` request. The client answers what was embedded and sends the `tools/call` again with a fresh JSON-RPC id. This repeats until the call reaches `complete`.

MRTR is the modern replacement for a legacy pattern in which the server calls `server.elicitInput`. Server-to-client requests are not allowed on a 2026-07-28 connection, so that call errors there. The MCP Inspector's test servers implement the old pattern as the `collect_elicitation` preset, which fails the same way on a modern connection.

The MCP Inspector drives MRTR manually. A round pauses at the pending-request modal, the dialog that the web client opens whenever a request is waiting on you, and carries the tag `input_required`. Your answer triggers the retry of the original request. In the Protocol view, all rounds appear inside one MRTR conversation, and unrelated traffic stays outside it.

A single modern test server in the Inspector repository, configured by `test-servers/configs/mrtr-showcase-http.json`, bundles every MRTR shape. Three of its tools make a good first tour. `mrtr_confirm` needs one elicitation round, so its conversation shows Round 1 tagged `input_required` and Round 2 `complete`. `mrtr_two_step` needs two elicitation rounds and threads them through `requestState`. `mrtr_sample` embeds a sampling request, which is routed to the Sampling panel.